**Coming back to a long terminal conversation without reprocessing all of it**

A prompt cache lasts only a limited time, and a long terminal conversation can sit untouched while its user is away. To spare the next message from reprocessing everything said so far, Claude Code acts during the idle period itself. It summarizes the long conversation, an operation it calls compacting, ahead of the moment the cache expires. This behavior belongs to the Claude Code command-line interface and is known as idle compaction.